The page github.com/settings/applications is where a user authorizes the Claude app for a GitHub organization that requires single sign-on (SSO). Open the Claude entry, find Organization access, and click "Grant" next to the relevant organization. The button may read "Request" instead, which means you don't have permission to authorize the app yourself. In that case a GitHub organization admin must approve your request from the organization's OAuth application policy settings.